**Same code, new project, every call fails**

A restaurant-menu translator runs well in a developer's sandbox project on Google Cloud. She deploys identical code to the client's project, and none of the requests to Claude succeed.

A likely cause is a service that was enabled only in the sandbox. With Claude Models on Google Cloud (Anthropic managed), `claude.googleapis.com` is the Google Cloud service that serves the API, and it defines the offering's IAM permissions as well. Each project that makes calls must have it enabled; calls fail without it.

She can check the client's project, substituting its ID:

```bash
gcloud services list --enabled --project=my-project-id
```

If `claude.googleapis.com` is absent from the output, she enables it with `gcloud services enable`, from the Claude page in the Google Cloud console, or under **APIs & Services**. A newly enabled service can take a moment to apply. The project also needs `anthropic-managed-claude.cloudpartnerservices.goog`.